**`--allowedTools` for Bash commands in Claude Code Action**

`--allowedTools` is the flag that allows individual Bash commands in Claude Code Action (`anthropics/claude-code-action`). It is passed through the action's `claude_args` input and takes a comma-separated list of patterns. In the example below, `Bash(npm:*)` covers npm commands and `Bash(git:*)` covers git commands, so both kinds are allowed without asking:

```yaml
claude_args: |
  --allowedTools "Bash(npm:*),Bash(git:*)"  # Allows npm and git commands without asking
```